An in-house lawyer is buried in a negotiation and tempted to let Claude run her email for the week: pick what matters, answer the other side, and decide how firm to be with a long-standing partner.

Claude for Outlook can triage her inbox, summarize threads, and draft replies, but her plan touches three uses for which it is not recommended. The first is client-facing or counterparty correspondence without reading the draft first, so she reads each reply before it goes out. The second is replacing her judgment on which emails matter or how to handle a relationship, so triage results inform her choices and the tone toward the partner stays her decision. The third is any mailbox containing privileged or regulated data without appropriate organizational controls, so if her mailbox holds such data, those controls need to be in place.